**"Set benchmarks for the progress that matters to you"**

"Set benchmarks for the progress that matters to you" is the final part of AI Fluency for Scientists, a beta Claude Academy course. It notes that new models come out often and that their public scores say little about your own work. Learners get a repeatable way to measure whether AI is improving at the tasks they care about, and they decide in advance what they will do when it is.